Where should a value that changes on every call go when prompt caching is in use on the Claude API? It belongs in the newest `user` message, the one about to be sent. The system prompt should remain a constant whose bytes are the same from turn to turn. When a timestamp, request ID or similar per-request value is templated into `system` instead, consecutive requests diverge there, and cache diagnostics reports the `cache_miss_reason` type `system_changed`.